A GitHub Enterprise Server instance, or an instance of another Git provider, has to accept incoming connections from certain IP addresses before Claude can get to its repositories and scan them for vulnerabilities. For a network team building an allowlist for Claude Security (beta, Enterprise plans), the addresses to permit for inbound traffic are those in the Outbound IP addresses list.